**Worked Example: Following One Envelope with LZ Virtual Mail**

A small business owner uses LZ Virtual Mail, the Claude Marketplace listing for LegalZoom Virtual Mail, to deal with digitized postal mail. She expects an envelope from a supplier.

*Finding it.* She asks Claude about new or unread mail and then narrows the search by sender. She could equally have searched by recipient, date, status, tag or content. The listed tools for retrieving mail items include `list_mail_items` and `get_mail_item`.

*Getting it opened.* Suppose the envelope has not been scanned yet. If the item is eligible, she can request that it be opened and scanned. Physical mail requests may require processing time, so the scan may not be ready at once. Among the related retrieval tools are `get_mail_item_envelope_image_url` and `get_mail_item_history`.

*Reading it.* With the scan in place, she can read the document or ask for a summary. The tools named for an item's contents are `get_mail_item_text` and `get_mail_item_pdf_url`.

*Following up.* If the item is tied to a shipment or a check, she can keep track of it from Claude, since LZ Virtual Mail supports tracking shipments and available check-forwarding activity. The tools with matching names are `get_shipment_by_mail_item` and `get_check_deposit_by_mail_item`.

*Finishing.* Her last decision concerns what happens to the item. Eligible mail can be archived, organized or securely shredded. The word "eligible" matters at this step just as it did for scanning, since these actions are offered for eligible items rather than for every piece of mail.